A fellowship applicant in immunology has the science worked out but no idea how to order it into a story. Phase 2 of Skill 8, Integration and Synthesis, in the Bio-Research plugin's scientific-problem-selection skill (anthropics/knowledge-work-plugins) supplies a narrative arc in five parts. Setting covers what the field knows, the gap or opportunity, and why it matters. Problem Statement gives the question. Your Approach explains what is novel about the angle and how the optimization function, taken from the Skill 3 impact assessment, shapes it. Strategy covers fixed versus floating parameters, mapped decision points, risk mitigation and adversity contingencies. Why You covers competitive advantage, lab expertise, passion and alignment, and timeline and resources. The applicant writes the five in that order, drawing on outputs of the earlier skills, in keeping with Skill 8's principle of telling a story through choices.